**Decision guide: choosing a prompting technique for images in the Claude API**

Whatever works for prompting Claude with text also applies to images. A short question is the risky choice, since simple prompts often produce poor results; "How many marbles are in this image?" might come back with the wrong number. The three situations below each point to a stronger approach.

**You need an exact count.** Give Claude a methodology, a procedure to follow in order. Ask it to identify the objects one at a time and assign each a number. Then ask for verification by a different method, such as starting from the bottom-left corner and working row by row from left to right.

**You have an image whose answer is already known.** Use a one-shot example, which is a single solved case inside the message. Include the image with the known count, state the correct answer, and only then ask about the target image. The solved case serves Claude as a reference point for the kind of analysis you want.

**You need a judgment that depends on several observations.** Write a structured prompt with numbered steps. For a fire risk assessment from a satellite image, the steps are residence identification, tree overhang analysis, fire risk assessment, defensible space identification, and a rating from 1 (Low Risk) to 4 (Severe Risk) with defined criteria for every level. Such a prompt can end this way:

```text
For each item above (1-5), write one sentence summarizing your findings, with your final response being the numerical rating.
```

The resulting assessments are much more accurate and useful than those from "provide a fire risk score."